Months ago, Dana exported a custom `ANTHROPIC_BASE_URL` in her shell for an experiment and forgot about it. Today, midway through a Claude Code session, she suspects that her company's centrally defined rules aren't in effect, and she would rather not quit to investigate.

She can run `/status` in the running session. Her company uses server-managed settings, the configuration that Owners on Teams and Enterprise plans define on claude.ai and Claude Code fetches from Anthropic's servers. `/status` shows the `Managed settings (remote)` line after a failed fetch. It also shows that line for some causes of a skipped fetch, such as a third-party provider variable or a custom `ANTHROPIC_BASE_URL` exported in the user's shell, which is Dana's case.

`/status` covers only some skip causes. To check the fetch outcome on a machine directly, `claude doctor` in Claude Code v2.1.248 or later reports the same line.